**Two `!fast` refusals: session and membership**

Claude Tag's `!fast` command turns fast mode on or off in Slack, and Claude says why when it doesn't apply it. `Fast mode isn't available for this session.` calls for running the command in a new thread; if that reply comes back again, the channel doesn't have fast mode available. `Only a workspace member who can use Claude here can change fast mode.` calls for a different person: ask a full member of the workspace who can message Claude in this channel to run it.